**`Auto mode needs a newer version of Claude Code`**

This message in Claude Desktop on third-party (3P) with an LLM gateway means that the built-in safety check has ended, but an earlier version of Claude Desktop still tries to use it. Updating Claude Desktop to 19.9903.1 or later fixes it. Until the update is installed, users should work in **Manual** mode and avoid asking Claude to use a browser or the preview pane.